An organization that turns down its members' request for a directory connector can also stop further requests for it in the same step. In the Claude API, `POST /v1/organizations/connector_requests/{directory_connector_id}/deny` refuses all the members waiting on that connector, and adding `block` also blocks the connector so that nobody among the members can ask for it anymore. The beta Organization reference names this operation Deny Connector Request.